"We locked down the purchasing agent yesterday. Why did it just order lumber without asking?" The question comes from a construction-estimating firm, where a planner agent delegates to a purchasing agent. The session that placed the order was brand new, and it was started on the planner.

In Claude Managed Agents on Amazon Bedrock (beta), the planner is a `coordinator`, the multiagent type that keeps a list of other agents. Setting `{"type": "always_ask"}` on the purchasing agent produced a new version of that agent. The policy change doesn't reach the coordinator's new sessions until the coordinator is updated to name that version.

The remedy is a second update, this time to the planner, naming the purchasing agent's new version. It must send the whole agent list, which an update replaces, and keep the `version` of every other entry.